Who learns about an unsupported value, the application or Claude? For data from a Model Context Protocol (MCP) server handled by the Anthropic TypeScript SDK's beta helpers, the answer depends on the path. Take a resource link, or a MIME type that the Claude API doesn't support. If an MCP tool wrapped by `mcpTools()` returns it, Claude is told, because `toolRunner()` delivers a tool result with `is_error: true` in place of an exception. If it turns up while prompt messages go through `mcpMessages()` or a resource goes through `mcpResourceToContent()`, the application gets a thrown `UnsupportedMCPValueError`.